**Q: Each of our subagents has its own eval. Once a subagent is absorbed into the main agent, those evals are still worth having, right?**

Yes. Anthropic's single-agent-loop-kit calls that move a fold: a subagent is turned into a skill and tools in the main agent. Its Baseline step says to keep per-subagent evals, because after a fold each one becomes the skill's own eval and gets pointed at the main agent. If your evals are instead tags or groups inside one shared set, each group is treated as that subagent's slice and is read on its own after the fold. A dataset with no runner is handled more sparingly. Claude notes it, and builds a runner only if the dataset would become part of the main metric.